The main Zoom MCP connector has a minimum recommended setup in the Zoom plugin's OAuth guide: a General app, user-level OAuth, and 7 MCP granular scopes included on the same app. Scopes are the permissions the user approves during authorization. The seven, covering AI Companion, Meeting, Recording and Zoom Docs, are:

```text
ai_companion:read:search
meeting:read:search
meeting:read:assets
cloud_recording:read:list_user_recordings
cloud_recording:read:content
docs:write:import
docs:read:export
```